**Q: What did the `claude plugin` commands start telling me in 2.1.295? And will the new README check break my strict CI run?**

Claude Code 2.1.295 added two messages. First, `claude plugin install`, `enable`, `disable` and `marketplace add` now warn you when the settings file they write to does not load. Second, `claude plugin validate` offers advice when a plugin's README lacks an install line, printing the line for you to paste in. That advice won't break CI: it never changes the exit code, and this holds even with `--strict`. A missing install line produces a suggestion in the output while the command's result stays as it would otherwise be.